A data engineer at a university has checked her webhook secret three times, yet every Zoom notification still fails its authenticity check. Her code parses the incoming JSON, turns it back into a string and hashes that string.

That round trip is the mistake the Zoom plugin's webhooks runbook warns against. The runbook, part of Anthropic's knowledge-work-plugins repository, says not to re-serialize parsed JSON for signature material. The signature is computed over the raw body:

```text
payload = "v0:" + x-zm-request-timestamp + ":" + raw_body
expected = "v0=" + HMAC_SHA256(webhook_secret, payload)
```

If `raw_body` differs from the original bytes, for example after pretty-printing or re-stringifying, verification fails. Her fix is to hash the body exactly as it arrived. The runbook's decision tree also names a raw body mismatch as one cause of a 401 invalid signature.